The Productboard connector for Claude lists 24 tools, and their names fall into two groups by prefix. Thirteen begin with `documents_`, for example `documents_get_document` and `documents_create_comment`. Eleven begin with `entities_`, for example `entities_get_entities` and `entities_list_portals`. The connector appears in the Claude marketplace and lets Claude work directly with data in Productboard, a product management platform.